After an IP range is taken off an organization's allowlist, the Compliance API activity feed (`GET /v1/compliance/activities`) can still show which range it was and whether it had been active. The removed range, for example "192.0.2.0/24", is reported in `ip_range`. Its prior status is reported in `ip_range_active`, with false meaning saved but inactive and true meaning active. Entries logged before these fields existed carry neither one. The activity type is `org_ip_restriction_deleted`.